The Published key fingerprints table determines which keys must have signed a checkpoint of the Access Transparency transparency log (beta, Compliance API). A key is required if the table lists it as signing on the date of the fetch, regardless of what the API's key set contains. Two exclusions apply: keys whose algorithm you do not support and, before February 12, 2027, the ML-DSA-65 key. On the switch date of a planned rotation, require either the old ECDSA key or the new one, according to which the checkpoint names.